# Claude in Academy: what the setting is and what it unlocks

Claude Academy is where people take courses about Claude and earn completion badges. Claude in Academy is an organization setting that decides whether the members of an organization can use Claude itself as they study there. The setting is offered on Team and Enterprise plans, with two exclusions: organizations that have a HIPAA-ready configuration, and organizations that run Claude through their own cloud provider.

With the setting on, a user gets five features, provided that the user holds an eligible seat in the organization and is signed in to Claude Academy.

| Feature | What it does |
|---|---|
| Ask Claude | Answers a question about the material being learned, drawing on Academy lessons and linking to courses, tutorials, and use cases |
| Chat with Claude | Suggests what to learn next |
| Visualize | Converts a lesson passage into a diagram |
| Quiz me | Tests the learner on a lesson passage |
| Knowledge checks | Lets the learner chat with Claude and receive feedback on their understanding |

The first two have similar names and different purposes. A learner who is confused by the current material uses Ask Claude, and a learner who is wondering where to go after it uses Chat with Claude. Visualize and Quiz me both work on a particular passage: one draws it and the other tests it.

Turning the setting off removes these five features for the organization's users without closing Claude Academy to them. Signing in, taking courses, and earning completion badges all remain possible.